**I'm connecting our self-hosted GitHub to Claude Code, and our network blocks the step that bounces my browser over to GitHub. Is there another way in?**

Yes, use manual setup. The guided flow for GitHub Enterprise Server (GHES) redirects your browser to the instance with a pre-filled app manifest, and network configuration can block that redirect.

In **Organization settings > Git providers**, find the GitHub Enterprise section and click **Connect**, or **Add instance** if an instance is already connected. Select **Add manually** instead of **Set up automatically**. You then create the GitHub App on the GHES instance yourself, give it the required permissions and webhook events, and enter its details in the form.

You need a Team or Enterprise plan, the Owner or Primary Owner role in your Claude organization, and permission to create GitHub Apps on GHES.